**Fixing `hook needs quotes around a path with a space` in Claude Code**

This notification, for example `Stop hook needs quotes around a path with a space (check.py)`, says that a shell-form `asyncRewake` hook's script didn't run because its unquoted path has a space. Find the hook that runs the named script and wrap the path in double quotes inside its `command`. In a JSON file, the inner quotes are escaped with backslashes:

```text
"command": "python3 \"${CLAUDE_PLUGIN_ROOT}/hooks/check.py\""
```